At a sprint planning meeting, a team lead balks at a proposal to replace one Claude request with three. The feature writes release announcements from engineers' notes, and she asks why the team should build and maintain more steps when one long prompt already covers everything.

The proposal is a chaining workflow, in which a large task is broken into smaller subtasks that are sent to Claude as sequential, focused requests. It might seem like extra work, but chaining often produces more reliable results than cramming everything into a single, complex prompt. The pattern is particularly useful when a task has many constraints or when Claude isn't consistently following all the requirements.

Her team's prompt carries many style rules that drafts sometimes break, so they split it: summarize the notes, draft the announcement, then revise it with specific instructions.